**Finding Things in the Claude Console's New Navigation: A How-To**

These steps apply to the redesigned navigation that Anthropic announced for the Claude Console in its changelog.

1. **Open the Claude Console.** No setup comes first. The new navigation is already on for all Console organizations, whether self-serve or sales-managed, and Anthropic states that there is nothing to turn on.

2. **Use the top bar for search, docs or credits.** A new bar at the top of the Console holds search, docs and your credit balance. If your task is one of those three, go there.

3. **Open a sidebar section for a page.** The sidebar is divided into sections, which are groups of Console pages. Each section opens its own short menu, and you choose the page from that menu.

4. **Look for an overview page.** Some sections have a new overview page. Others do not, so its absence in a given section is expected.

5. **Allow for new names.** If a page you used before does not appear under the name you remember, keep in mind that a few pages were renamed or merged in this redesign. Check the section menus for a different label, or for a page that has been combined with the one you want.